An endpoint engineer at a publishing house worries that an editor's casual question could end with commands running directly on a company laptop. The editors use Chat in Claude Desktop on third-party (3P).

In a Chat conversation, Claude cannot run code on the host, and it has no shell access there. What happens beyond that depends on advanced file analysis, the feature that lets Claude run code against attached files. With it off, the sandbox virtual machine (VM) is never started for Chat. With it on, code runs only inside the sandbox, an isolated local VM, and never on the host itself.

The engineer should review plugins separately. Some Chat restrictions don't apply to a plugin that the conversation loads, because its hooks and mods run on the device as the user.